"Send, then drain" names the interrupt pattern for Claude Managed Agents. The client sends `user.interrupt` and then keeps reading the event stream until the session is truly done. Two conditions end the loop: `session.status_terminated`, or `session.status_idle` with a `stop_reason.type` other than `'requires_action'`. In TypeScript:

```ts
await client.beta.sessions.events.send(session.id, {
  events: [{ type: 'user.interrupt' }],
})

for await (const event of stream) {
  if (event.type === 'session.status_terminated') break
  if (
    event.type === 'session.status_idle' &&
    event.stop_reason.type !== 'requires_action'
  ) break
}
```